**I'm adding a config allowlist so we only enable Resumable Messages refusal handling on supported models. What are the exact IDs?**

Fourteen models support refusal and fallback handling with Resumable Messages, which is in beta under the header `resumption-2026-10-08`. Grouped by family:

- Fable: `claude-fable-5`, `claude-fable-5-1`, `claude-fable-5-2`
- Mythos: `claude-mythos-5`, `claude-mythos-5-1`, `claude-mythos-5-2`
- Opus: `claude-opus-4-8`, `claude-opus-5`, `claude-opus-5-5`, `claude-opus-5-6`
- Sonnet: `claude-sonnet-5`, `claude-sonnet-5-5`, `claude-sonnet-5-6`
- Haiku: `claude-haiku-5-5`

Keep this allowlist separate from your choice of retry target. When you hand a refused turn to another model with a resumption token, the `model` you set must be one that a fallback credit retry allows.